**Q: I work at a private equity firm, and a colleague told me Anthropic has a program for firms like ours. I assumed it was only about getting Claude into our own deal team's hands. Is that right?**

That isn't how Anthropic describes it. The program is called the PE Partner program, where PE stands for private equity, and its focus is the firm's portfolio, meaning the companies that the firm has invested in. In Anthropic's words: "We partner with private equity firms to drive Claude adoption and success in their portfolios." The private equity firm is the partner in the arrangement, and the stated aim is for its portfolio companies to adopt Claude and succeed with it.